Amara launched her study assistant from a folder for her moot court brief, while her old exams sit in Downloads and Dropbox. She needs to know whether setup will be able to read them.

The cold-start-interview skill of the law-student plugin, in Anthropic's claude-for-legal repository, includes an install scope check before the orientation. If Claude notices that the working directory is inside a project rather than the user's home directory, the skill has it warn once that the plugin may be project-scoped, meaning it can read only files in that directory. Claude then asks the user to confirm one of two options before proceeding. Amara can continue with project scope, in which case she must move her exams into the folder. She can instead pause and reinstall user-scoped, following QUICKSTART.md. When the working directory is the home directory, the check is skipped silently.